# How to obtain informed consent under Section 10.1 of the clinical-trial-protocol skill

These steps follow the Informed Consent Process that the clinical-trial-protocol skill, part of Anthropic's anthropics/life-sciences repository, writes into a protocol.

1. **Prepare the documents.** Adults receive an informed consent form (ICF). Minors under 18, if the study includes them, give assent. Optional consents cover future specimen or data use and genetic research.
2. **Check the content.** The skill lists these key elements under 21 CFR 50.25: research purpose, duration, procedures, experimental nature, risks and discomforts, benefits, alternatives, confidentiality, compensation (if applicable), voluntary participation, withdrawal rights and contact information.
3. **Set the language.** Use the participant's native language, write at an 8th grade reading level, and avoid jargon.
4. **Assign the right person.** The principal investigator (PI) or a qualified trained designee obtains consent, and does so before any study-specific procedures.
5. **Hold the discussion.** Explain the study verbally, provide the written ICF, allow time to review it (at least 24 hours if possible), answer questions, and stress that participation is voluntary and that the participant may withdraw.
6. **Document it.** The participant, or a legally authorized representative (LAR), and the person obtaining consent sign and date the form. File the original in study records, give the participant a copy, and record consent in the medical record.
7. **Repeat when risks change.** If an amendment adds new risks, submit the amended ICF to the institutional review board (IRB). Currently enrolled and new participants both sign the updated form.

For compliance, the skill cites 21 CFR Part 50, ICH-GCP E6(R2), IRB requirements and, in US studies, HIPAA Authorization.